**How do I hook a Claude Managed Agent up to GitHub's MCP server, and where in the agent config does my credential go?**

No credential goes in the agent config. In `client.beta.agents.create()` you declare the server under `mcp_servers`, then add an `mcp_toolset` entry to `tools` whose `mcp_server_name` matches the server's `name`, alongside the `agent_toolset_20260401` toolset. In TypeScript:

```ts
const agent = await client.beta.agents.create({
  name: 'GitHub Agent',
  model: 'claude-opus-5-6',
  mcp_servers: [
    { type: 'url', name: 'github', url: 'https://api.githubcopilot.com/mcp/' },
  ],
  tools: [
    {
      type: 'agent_toolset_20260401',
      default_config: { enabled: true, permission_policy: { type: 'auto' } },
      configs: [
        { name: 'web_fetch', enabled: false },
        { name: 'web_search', enabled: false },
      ],
    },
    { type: 'mcp_toolset', mcp_server_name: 'github' },
  ],
});
```

Authentication arrives at session creation, through `vault_ids` naming a vault that contains the GitHub MCP OAuth credential.